A school's field-trip planner runs on Python and Flask, with Claude Managed Agents doing the planning. Its developer needs one route that accepts state-change messages from Anthropic and turns away forged ones, and she is unsure which status codes to send.

Managed Agents webhooks supply the messages, and `client.beta.webhooks.unwrap()` verifies them. It raises when verification fails, so the call sits in a `try` block:

```python
import anthropic
from flask import Flask, request

client = anthropic.Anthropic()  # reads ANTHROPIC_WEBHOOK_SIGNING_KEY from env
app = Flask(__name__)


@app.route("/webhook", methods=["POST"])
def webhook():
    try:
        event = client.beta.webhooks.unwrap(
            request.get_data(as_text=True),
            headers=dict(request.headers),
        )
    except Exception:
        return "invalid signature", 400

    # dedupe on event.id, then switch on event.data.type
    return "", 204
```

A failure returns 400 with "invalid signature". A handled event returns 204, and any 2xx status acknowledges the delivery. `request.get_data(as_text=True)` matters: it is the raw body, whereas `.get_json()` leads to changed bytes and a broken signature check.